**When someone attaches a document, where does it show up in the Inference hooks prompt JSON? I expected `content` to be a plain string.**

`content` is an array of typed blocks. In the Inference hooks prompt frame (Claude Enterprise only), `messages` holds the conversation transcript up to the current model call, and each entry has a `role` plus that array. An attached file is an `attachment` block next to the user's `text` block:

```json
{
  "role": "user",
  "content": [
    { "type": "text", "text": "Summarize the attached report." },
    {
      "type": "attachment",
      "file_name": "q2-report.txt",
      "media_type": "text/plain",
      "size_bytes": null,
      "text": "Q2 revenue grew 14% quarter over quarter..."
    }
  ]
}
```

`size_bytes` can be null, as shown, and the attachment's `text` holds its text content when available.